**I assumed the user profiles API was off limits once HIPAA readiness is enabled for an organization. Is that so?**

It remains available. A HIPAA-enabled organization can use user profiles on the Claude API (`/v1/user_profiles`), but the API isn't a HIPAA-eligible service, so the profile data you send must contain no protected health information (PHI). Profiles hold metadata about your end customers and contain no prompts or outputs. They also aren't eligible for zero data retention (ZDR), under either Legacy ZDR or the beta Enterprise Frontier Safeguards (EFS ZDR). Whatever profile data you send is kept under Anthropic's standard policy until you delete the profile.